**The Server Credentials Behind a Zoom Video SDK Unity App**

The Zoom Plugin is a partner-built Claude plugin in the GitHub repository anthropics/knowledge-work-plugins. It helps with planning, building and debugging Zoom integrations. Among its reference files is one on environment variables for Unity apps that use the Zoom Video SDK, stored at `partner-built/zoom-plugin/skills/video-sdk/unity/references/environment-variables.md`.

That reference tabulates five variables in two groups. Three are required: `ZOOM_VIDEO_SDK_KEY`, `ZOOM_VIDEO_SDK_SECRET` and `VIDEO_SDK_TOKEN_ENDPOINT`. The other two, `VIDEO_SDK_SESSION_NAME` and `VIDEO_SDK_USER_NAME`, are marked "Runtime" instead.

Two of the required variables come from Zoom itself. The first is `ZOOM_VIDEO_SDK_KEY`, whose purpose the reference gives as "Video SDK credential pair (server use)". A developer finds it by following Zoom Marketplace -> Video SDK app -> App Credentials.

The second is `ZOOM_VIDEO_SDK_SECRET`, described as the "Token signing secret". It sits in the same place, under App Credentials for the Video SDK app in Zoom Marketplace. Its requirement carries a condition that the key's does not: where the key's entry reads "Yes", the secret's reads "Yes (server only)". The secret is therefore mandatory, but it belongs on the server and not in the Unity app.

Both credentials are tied to the server in the reference, each in its own way. For the key, server use appears in the description of what it is for. For the secret, the restriction is attached to the requirement itself. These two are also the only variables of the five whose names begin with `ZOOM_`, and the only two whose listed origin is Zoom Marketplace.